Every Zoom Video SDK app needs a value that identifies the app, and that value sits in Zoom Marketplace, under the Video SDK app's App Credentials. According to the Zoom plugin for Claude in the anthropics/knowledge-work-plugins repository, the standard `.env` key for this app identity is `ZOOM_VIDEO_SDK_KEY`, and it is a required key.